Task Delegation, as taught in Claude Academy's course AI Fluency for Small Businesses, means asking "should AI do this?" and not just "can it?". It falls under Delegation, one of the four dimensions of the 4D Framework alongside Description, Discernment and Diligence. Applied to a small business, the question sorts work in a concrete way: documented FAQs are great candidates for AI, while complaints and judgment calls stay with humans.